**Progress updates on Claude models**

Progress updates are notes that some Claude models write as they work. On the models that write them, an agent's notes between tool calls come back from the Claude API as thinking blocks. This holds only for those models, so a developer planning to suppress commentary between tool calls should first check whether the target model is one of them.